**Q: Can server-side context editing remove old images for me, wherever they sit in the conversation?**

Only some of them. On the Claude API, context editing can clear old tool results with no client edit, and an image inside a `tool_result` goes with it. For an image in a plain user turn, no server-side pruning exists.

Placement therefore matters on models with preserved thinking, such as Claude Fable 5.2, where thinking blocks are checked against earlier messages and a client-side removal costs the reasoning after it. When a tool renders a map or downloads a product photo, return that image in the `tool_result` of the same tool call instead of attaching it to a user turn. The server can then clear it later without invalidating thinking.